RUN-NOTES.md is a file in the Claude Code Migration Kit, the GitHub repository anthropics/code-migration-kit-with-claude-code, which holds prompts, templates and scripts for running large-scale language migrations with Claude Code. The file documents the test runs in which those prompts and scripts were dogfooded before publishing. Its title calls the contents "receipts from this kit's own test runs", and it covers three things: what ran, what broke, and what changed in the kit as a result.